`system`, `tools` and the opening message are the three things a harness keeps as last sent to preserve thinking in a running Claude API conversation. Moving a file out of the opening message or out of `system` is the exception, and that move is an edit that invalidates the conversation's earlier thinking. Two other changes also still reach running conversations: safety changes, appended as a `tool_removal` block or system message, and required deletions of secrets, injected text or personal data.